**Old sessions broke after rolling back to 0.16. Are they lost?**

*We rolled self-hosted Claude Managed Agents back from a newer release, and conversations that were working there now fail.*

Some are recoverable. Releases 0.16.x and earlier can't always continue a session that the newer release served, so start a new session for now. The error tells you what happens to the earlier one.

A session that returns `model_request_failed_error` on every turn can pick up again after your next upgrade. You'll recognize it by the text `The block is bound to a different conversation` on the Claude API, or `the model request failed with status 400` on other providers.

A session that shows `unknown_error` has ended, and there is no way to continue it.